A bioinformatics postdoc switches Claude Code to auto mode so that it can tidy his analysis scripts while he is at the bench. He wonders whether the automatic review already walls Claude off from the rest of his computer.

It does not. Auto mode replaces the permission prompt with a classifier that reviews actions. That review is a per-action control, not an isolation boundary that restricts what a command can access once it runs.

An isolation boundary is not required for auto mode the way it is for `--dangerously-skip-permissions`, but it still adds defense in depth for unattended runs. To add one, he starts with the preconfigured dev container, any container or VM, or the sandbox runtime (a beta research preview). The sandboxed Bash tool alone constrains only shell commands and is not sufficient for fully unattended work.